**Q: I came across something called SAP MDK Server in the Claude marketplace. What exactly is it?**

SAP MDK Server is a plugin listed in the Claude marketplace, and the thing it provides is a Model Context Protocol (MCP) server. The letters MDK in its name stand for Mobile Development Kit, an SAP product, so the plugin is aimed at people who develop MDK applications and want AI assistance while doing so. Its listing describes it in one line as a "Model Context Protocol (MCP) server for AI-assisted development of MDK applications." The page for it is at claude.com/marketplace/plugins/sap-mdk-server.